A nightly job for a library consortium asks Claude several separate questions about catalog websites. The developer assumed each finished run would shut its browser down, so she creates a new one per question and never closes any of them.

In the browser toolset of the Anthropic Python and TypeScript SDKs (beta), the tool runner never closes the toolset. A single driver instance, the object operating the browser, can therefore serve several runs, and closing it is her job. In Python, a `with` block around all the runs handles both points. `ExampleBrowser` stands in for a real provider's driver class.

```python
client = Anthropic()
with ExampleBrowser() as browser:
    for question in questions:
        runner = client.beta.messages.tool_runner(
            model="claude-opus-5-6",
            max_tokens=1024,
            tools=[browser],
            messages=[{"role": "user", "content": question}],
        )
        for message in runner:
            print(message)
```

TypeScript code calls `await browser.close()` in a `finally` block.